A print-shop ordering platform runs separate Claude organizations for North America, Europe and Asia, all connected in Anthropic's Verification Portal. Its project tracker holds three identical tasks, one per region, for agreeing to the terms that let it offer customers no data retention.

One task is enough. For organizations linked in the portal, the **Platform Zero Data Retention terms** are accepted once, in a linked organization that's on the Claude API. That acceptance covers the other linked organizations, with two exceptions: an organization that is HIPAA-ready, and one that isn't set to **Customer use**.

The useful work is checking each region's organization against those two conditions. For one on a cloud platform, the Anthropic account team checks the **Customer use** setting. Timing needs care too, because accepting too early can give zero data retention to end customers who aren't eligible.